**Q: Full model list for the browser and computer SDK toolsets on Amazon Bedrock, please.**

Amazon Bedrock lists 10 models:

- Claude Opus 5.5, Claude Opus 5 and Claude Opus 4.8
- Claude Sonnet 5.5 and Claude Sonnet 5
- Claude Haiku 5.5
- Claude Fable 5.1 and Claude Fable 5
- Claude Mythos 5.1 and Claude Mythos 5

The toolsets are classes in the Python and TypeScript SDKs that send Claude's browser or desktop calls to a driver you supply, and on Bedrock they're in beta through the Messages API. Four models supported on the Claude API aren't on Bedrock's list: Claude Opus 5.6, Claude Sonnet 5.6, Claude Fable 5.2 and Claude Mythos 5.2.